Customers of Amazon Web Services (AWS) who want to build generative AI applications can get both the tools for that work and secure cloud access to foundation models from one fully managed service. That service is Amazon Bedrock. Anthropic's Claude reached general availability on it as of September 28, 2023, the date of the Anthropic announcement that characterized Amazon Bedrock this way.